**What kind of key for updating RBAC group default Claude Code managed settings?**

An Admin API key at the organization level, carrying the `write:claude_code_managed_settings` scope. That is the credential accepted by `POST /v1/organizations/claude_code/managed_settings/rbac_group_default`, the endpoint that sets, replaces or clears the default Claude Code managed settings. Check both parts before you call it: the key is an organization-level Admin API key, and its scopes include that write scope.

Pass it as a bearer token:

```bash
-H "Authorization: Bearer $ANTHROPIC_API_KEY"
```

The key alone is not enough. The Claude Code Managed Settings API is a beta for Claude Enterprise organizations only, and each request also needs `anthropic-beta: ce-claude-code-managed-settings-2026-10-06`.